The `secret-config.md` file of Claude for Manufacturing specifies what a skill says when a user pastes a credential, such as a NetSuite token or a Limble secret, into chat. The reply makes three points: the credential has touched the transcript, so it must be rotated; connector auth happens in Claude's connector settings or the environment, never in chat; and nothing was done with it. Credentials are never accepted from chat, and the plugin's profile route exists for commercial rates only.